**The `project_ids[]` filter on the remote session list**

`project_ids[]` narrows the Claude Compliance API's remote session list (Claude Enterprise only) to the sessions of particular projects. It takes 1–10 values. Only projects in the new projects experience qualify, meaning those whose `is_coordinated` is `true`, and the List projects endpoint supplies their IDs.

```bash
curl --fail-with-body -sS -G \
  "https://api.anthropic.com/v1/compliance/apps/sessions/remote" \
  -H "x-api-key: $ANTHROPIC_COMPLIANCE_ACCESS_KEY" \
  -H "anthropic-version: 2026-10-21" \
  --data-urlencode "organization_ids[]=91012d09-e48b-438e-a489-1bebfd8fa6f9" \
  --data-urlencode "project_ids[]=chan_01Hq7ZkXw3Tn5vB8mRc2LdPy"
```